The annotations in before-after-examples.md, part of the brand-voice-enforcement skill in Tribe AI's Brand Voice plugin for Claude Cowork, appear under the heading "What Changed" and explain rewrites along two lines. One is voice attributes, the qualities that the text expresses, such as Confident, Data-driven, Direct and Approachable. The other is tone, described by three settings rated from low to high: formality, energy and technical depth. The cold outreach email, for instance, is marked "Tone: Energy HIGH".